Managing the workspaces linked to an organization's service account in the Claude API comes down to three actions: adding one, listing them, and removing one. Each action has its own operation, named Add Workspace To Service Account, List Workspaces For Service Account, and Remove Workspace From Service Account. Together they form the service account Workspaces endpoints, which are documented in the beta API reference.